# Reference card: values Claude Code accepts in the Enterprise Admin Console JSON

Each key in the JSON on the Enterprise Admin Console's **Claude Code** page takes effect only with a particular kind of value.

| Key | Value Claude Code applies |
| - | - |
| `permissions.deny`, `permissions.ask` | List of rules |
| `permissions.disableBypassPermissionsMode`, `permissions.disableAutoMode` | `"disable"` |
| `permissions.blockReadsOutsideWorkingDirectories` | `true` |
| `deniedModels` | List of models |
| `maxEffortLevel` | An effort level |
| `blockedMarketplaces` | List of marketplace sources |
| `companyAnnouncements` | List of text |
| `strictKnownMarketplaces` (2.1.359 or later) | List of marketplace sources |
| `autoMemoryEnabled` (2.1.359 or later) | `false` |
| `claudeMd` (2.1.359 or later) | Text |

## Values that misfire

Wrong values fail in two opposite ways. For most switches and groups, an unreadable value makes Claude Code use the strictest option: writing `"disableBypassPermissionsMode": "allow"` inside `permissions` leaves bypass permissions mode blocked for all developers until the value is corrected. A deny setting that isn't a list goes the other way, so `"deniedModels": 5` denies no model at all. An entry in `blockedMarketplaces` that supplies only a name likewise blocks nothing.

## A valid rule that a developer can silence

A `permissions.ask` rule of `Bash` or `Bash(*)`, meaning Bash with no pattern, normally prompts before commands. When a developer turns `sandbox.autoAllowBashIfSandboxed` to `true`, commands running in the sandbox no longer trigger that prompt. Adding `"sandbox": { "autoAllowBashIfSandboxed": false }` to the console's JSON prevents this.